The `result` field of the Claude Compliance API activity `github_token_import` gives the outcome of a user's attempt to import a personal GitHub access token for Claude Code. It is required and takes one of eight values:

- `"imported"`
- `"failed_internal"`
- `"rejected_feature_disabled"`
- `"rejected_invalid_credential"`
- `"rejected_missing_repo_scope"`
- `"rejected_tenant_not_ready"`
- `"rejected_zdr_policy"`
- `"unspecified"`

The activity is returned by `GET /v1/compliance/activities`.